BillingMart's MCP server, the plugin that links Claude to a BillingMart workspace, has users connect through OAuth with scoped permissions. Its Claude marketplace listing adds that each tool operates within the connected user's existing access rights, so the rights a person already holds set the limit on what the tools do for that person.